Someone who wants Claude to understand them better has three tools available, and they differ in purpose. Preferences that should hold across the whole account belong in the setting called Instructions for Claude. Context that matters only inside one project goes into project instructions. A particular behavior or capability to add to conversations comes from skills. Together these make up the personalization features of Claude.